Priya, a logistics planner, gets a new work laptop on Friday and wants her chats and projects to come with her. A colleague told her there was a button to save everything to a zip file, but she has searched every Settings page and can't find it.

She uses Claude Desktop on third-party (3P), which keeps conversations and settings on the device. Its export and import are both off by default. When Settings has no **Import & export** page, or the page appears without an **Export…** button, Priya has to ask her administrator to turn on export and import. With managed configuration, the administrator sets `claudeAiImport` to:

```json
{"enabled": true, "exportEnabled": true}
```

After that, Priya does the remaining steps herself: she exports to a zip file on the old laptop and imports that file on the new one.